In a pull request for a genealogy-research helper, a contributor imports a utility from deep inside the Claude library. It has no leading underscore and imports cleanly, so he argues it's fair game. Nothing in Anthropic's reference mentions it.

The reviewer has good grounds to push back. The Anthropic Python SDK generally follows SemVer (semantic versioning), yet it may ship backward-incompatible changes in a minor version when they concern library internals that are technically public but not intended or documented for external use. Being importable doesn't earn that utility protection. It could change in an ordinary minor release, breaking the helper with no major version bump as a warning. The safer route is documented surface, such as the `Anthropic` client and `client.messages.create`:

```python
from anthropic import Anthropic

client = Anthropic()
message = client.messages.create(
    model="claude-opus-5-6",
    max_tokens=1024,
    messages=[{"role": "user", "content": "Hello, Claude"}],
)
```